Real meeting-search, recording-resource, and document workflows become possible for Claude once it can discover and execute tools live against Zoom-hosted MCP servers. Whiteboard-specific tool access comes as well, when applicable. These capabilities are what the connectors of the Zoom Plugin add on top of its standalone mode, in which Claude uses the bundled skills and reference material.